Feature Dev, a plugin in the Claude marketplace, divides feature work into seven phases. They are discovery, codebase exploration, clarifying questions, architecture design, implementation, quality review, and a final summary. The plugin walks the user through these phases, so four of them are listed ahead of implementation and two follow it.